Marcus maintains an internal training portal and wants his code to react to things that happen during a meeting. A colleague's snippet subscribes with one method name, a tutorial uses another, and he cannot tell which applies to his page.

It depends on which half of the Zoom Meeting SDK for Web the portal uses. According to the zoom-meeting-sdk-web skill in the partner-built Zoom plugin, Client View (the full-page interface built on the global `ZoomMtg` object) handles events with `inMeetingServiceListener()`. Component View (the embeddable interface built on an instance from `ZoomMtgEmbedded.createClient()`) uses `on()` and `off()` instead.

Marcus can check his import line. If it reads `import { ZoomMtg } from '@zoom/meetingsdk'`, he is on Client View and uses `inMeetingServiceListener()`. An import from `@zoom/meetingsdk/embedded` means Component View, with `on()` and `off()`.